**The join on email that drops rows**

Mei-Lin matches Claude spend to her hospitality group's staff directory by email address, and a few rows fail to match each month because the address is empty.

The data comes from the legacy Get Per-User Cost endpoint, `GET /v1/organizations/analytics/user_cost_report`, available on Claude Enterprise with a `read:analytics` API key. Its `actor.email_address` field is a string or null. The address is still returned for most users who are no longer members of the organization or its associated organizations. It is null when the account has been deleted, and null for system-minted service accounts, which have no person's mailbox behind them. It can also be withheld, and so null, for a user who is no longer a member.

Mei-Lin switches her join to `actor.user_id` and checks `actor.name` to spot service accounts. A new integration should use `GET /v1/organizations/analytics/cost`.